After issuing a fresh API key for his newsroom's archive server, Malik pasted it into the Terraform file and found that Terraform noticed nothing. He wants the new key to reach the stored credential without rebuilding it.

The cause lies in how the Anthropic Terraform provider (public beta) handles `auth.static_bearer.token_wo` on the `anthropic_beta_vault_credential` resource. That argument is the bearer token sent to an MCP server, and Terraform never stores it, so Terraform has no way to tell that the value changed. The companion argument `token_wo_version`, a Number, solves this. Malik sets it to any number and changes it each time `token_wo` changes, for example from 1 to 2:

```terraform
static_bearer = {
  token_wo         = "bearer_exampletoken"
  token_wo_version = 2
  mcp_server_url   = "https://example-server.modelcontextprotocol.io/sse"
}
```

That change sends the configured `token_wo` to the API in place. The number in `token_wo_version` is itself never sent to the API.